Backend developers at a fintech startup already use the AWS CLI daily and are tired of typing a login command whenever their credentials lapse. Their lead wants Claude to reuse the existing setup.

Named profile authentication (`inferenceBedrockProfile`) in Claude Desktop on third-party inference (3P) with Amazon Bedrock fits them; it needs AWS CLI v2 and a pushed `~/.aws/config` on each device. What a developer sees at first launch depends on the AWS SSO cache. If the cache is fresh, the app shows a welcome screen with a button to continue. If not, it prompts in-app and runs this command for the user, which opens the browser:

```
aws sso login
```

Later, when the IAM Identity Center session expires, the app prompts in-app once more and re-runs the same command.